While reading through a test workspace he set up to try out prompts for release notes, a backend developer decides it is junk. He already has it open in Claude and would rather not go back to the list to get rid of it.

A classic Claude project can be deleted from its own page. With the project open, he clicks the three dots ("..." button) next to the pin, the icon that adds a project to pinned items in the left side panel. He selects "Delete," then confirms in the pop-up by clicking "Yes, delete." This removes the project permanently, and its chats, files and instructions cannot be recovered. If the project is archived, he must unarchive it first to see the delete option. If it were the original of an upgraded project, he would keep it.